A scheduled worker at a laundromat-equipment monitoring company turns machine alerts into plain-language summaries with Claude, and each summary should be charged to the laundromat chain it concerns. No person is present when the worker runs, so the team has to decide which identity the back end acts as.

Claude Platform OAuth answers this with a service account, a non-human account in your Claude organization. One of them has a specific job for your app: the operator service account is the one your back end authenticates as to bill a customer. It belongs to the monitoring company's own Claude organization, not to the chain's, and it isn't any employee's account.

Requests that bill a customer go to the Claude API at `https://api.anthropic.com`. Since Claude Platform OAuth is a Beta Service, endpoints, parameters, and behavior can change while the beta lasts.